**Why didn't Cyera just use an open-source agent tool instead of Claude Cowork?**

Cyera did look. Joe Tustin, its Principal Technologist for Applied AI, said his first attempt turned up some open-source projects, and he found no shortage of code harnesses. The hard thing to find was a user interface that was not very clearly built by engineers. Such tools make sense to someone who understands what a routine or a cron job is, he said, but a person who has never worked with those concepts won't know how to use them. On seeing Claude Cowork, Tustin decided that it "meets us exactly where we are."